**Starting a blank `.rb` file to trace Claude API calls. Is `require "anthropic"` enough by itself, and how fancy does the client constructor need to be?**

The setup uses two require lines: `require "anthropic"` loads the Anthropic Ruby SDK, and `require "opentelemetry/sdk"` loads the OpenTelemetry SDK. The constructor can stay plain. After the tracer provider is registered, the client can be created as `Anthropic::Client.new` with no arguments.

```ruby
require "anthropic"
require "opentelemetry/sdk"

OpenTelemetry::SDK.configure do |config|
  config.add_span_processor(
    OpenTelemetry::SDK::Trace::Export::SimpleSpanProcessor.new(
      OpenTelemetry::SDK::Trace::Export::ConsoleSpanExporter.new
    )
  )
end

client = Anthropic::Client.new
```

The `configure` block in the middle is the registration, and this one sends each span to the console. It needs to run before the first call you want traced.